Getting an engagement's attachments and polling its recording status in Zoom Contact Center are not mapped to the general engagement read scope, `contact_center:read:engagement:admin`. The Zoom plugin's `skills/oauth/references/granular-scopes.md`, in the anthropics/knowledge-work-plugins repository, gives each of these calls an OAuth scope of its own. Polling a recording's status takes `contact_center:read:engagement_recording_status:admin`, and fetching attachments takes `contact_center:read:attachment:admin`.